**What Claude Code `Read` deny rules cover**

`Read` deny rules in `permissions.deny` apply to Claude's built-in file tools in Claude Code. In Bash, they can cover file commands that Claude Code recognizes, such as `cat` and `head`, when a denied path is an argument, and also the target of a redirection like `< file`. For the built-in Grep and Glob tools, excluding denied paths from results is a best-effort attempt. A Bash search such as `grep -r` or `find`, run over a directory containing denied files, includes those files in its output.